**`response.content` and its text blocks**

`response.content` holds the content blocks returned by `client.messages.create` in the Anthropic Python SDK. Each block has a `type`, and blocks of type `"text"` carry their words in `block.text`. The Claude Cookbook's Deepgram notebook (April 10, 2024) loops over the blocks, keeps only those whose type is `"text"`, and concatenates them with no separator into one string called `content`, which contains the generated interview questions.

```python
content = "".join(block.text for block in response.content if block.type == "text")
```